`createDoughnutChart(canvasId, labels, data)` is a Chart.js helper in the build-dashboard skill, part of the data plugin in Anthropic's GitHub repository anthropics/knowledge-work-plugins. It creates a chart of type `'doughnut'` with a `'60%'` cutout, `responsive: true` and `maintainAspectRatio: false`. Each segment's fill comes from the dashboard's `COLORS` array with `'CC'` appended, and a white border of width 2 outlines it. The legend is placed on the right.

```javascript
type: 'doughnut',
data: {
    labels: labels,
    datasets: [{
        data: data,
        backgroundColor: COLORS.map(c => c + 'CC'),
        borderColor: '#ffffff',
        borderWidth: 2,
    }]
},
options: {
    responsive: true,
    maintainAspectRatio: false,
    cutout: '60%',
    plugins: {
        legend: {
            position: 'right',
            labels: { usePointStyle: true, padding: 15 }
        }
    }
}
```